**How to Set Up Claude Cowork and Run a First Task**

Claude Cowork is a working session with Claude: you say what needs doing, Claude makes a plan and executes it, and you steer while it runs. These steps cover setup and one complete task.

**Set up three things**

- A working folder for the task.
- Connectors.
- A permission mode.

Cowork acts on your behalf, so pair this setup with safe-working habits from the first session onward.

**Delegate the task**

1. Write a prompt that describes the multi-step task. For example, ask for a comparison document built from several vendor proposals in your working folder.
2. Reply to the clarifying questions that Claude asks.
3. Read Claude's plan. Reviewing plans is one of the habits of working safely in Cowork.
4. Steer in the middle of the task if the direction needs to change, such as adding a criterion to the comparison.
5. Review the deliverable when Claude finishes. Checking outputs is the counterpart to checking plans.

**Check in from another device**

You can start a Cowork task, or look in on one, from your phone or from any browser.

**Before you add skills**

Later you may build skills, which capture your recurring processes for Claude. The same caution applies to them: validate a skill with evals, meaning tests of how the skill performs, before you rely on it.